Diego catalogs recordings for a community radio station. His script sends Claude a pile of show notes to summarize in one bulk job, sleeps for a fixed ten minutes and assumes that the work is done. He'd like a real signal in place of the guess.

The Message Batches API provides one in the batch's `processing_status` field. As the Claude Cookbook's tutorial of October 8, 2024 shows, the value is `'in_progress'` while the requests are being processed and becomes `'ended'` when processing has finished. Diego can retrieve the batch repeatedly through the Python SDK's beta namespace and stop at `'ended'`. That status describes the batch as a whole; each request has its own result type, such as `succeeded` or `errored`.

```python
import time
import anthropic

client = anthropic.Anthropic()
while True:
    batch = client.beta.messages.batches.retrieve(batch_id)
    if batch.processing_status == "ended":
        break
    time.sleep(5)
```